**I assumed I'd look up a Claude API workspace by adding `?name=...` or sending a JSON body. Where does the identifier actually go for Get Workspace?**

It goes in the URL path, and it is the ID, not the name. The Get Workspace endpoint of the Claude API, part of the beta organization workspaces group, has exactly one path parameter: `workspace_id`, a string containing the ID of the Workspace to retrieve. The route is `GET /v1/organizations/workspaces/{workspace_id}`.

For a Workspace whose ID is `wrkspc_01AbCdEfGhJkLmNpQrStUvWx`, the request line looks like this:

```
GET /v1/organizations/workspaces/wrkspc_01AbCdEfGhJkLmNpQrStUvWx
```

The Workspace's `name` is something you read from the response once the ID has selected the Workspace.